Dmitri administers Claude Code for a company that already controls its own encryption keys and recently began sending developer sessions through an internal routing service. He assumed the keys covered everything those sessions produce.

There is an exception. When an organization uses customer-managed encryption keys (CMEK) and routes Claude Code through an LLM gateway, meaning a service between Claude Code and the cloud provider, or through a custom `ANTHROPIC_BASE_URL`, CMEK doesn't apply to Claude Code's operational telemetry on those sessions.

If Dmitri decides to switch telemetry off, he doesn't have to ask each engineer to do it. The setting to use is `DISABLE_TELEMETRY`, and delivering it through Claude Code's managed settings turns telemetry off for every developer in the organization.